Someone who leaves a long Claude Code conversation for a while and does not want it compacted in the meantime can prevent that with the `idleCompaction` setting. Someone who wants plan mode's plan files written to a location of their choosing sets `plansDirectory`. The scope is the same for the two keys: user, project, local, and managed settings files all accept them.